**If I switch on `defer_loading` for MCP tools, is it a request-wide setting that hits every server I've attached?**

It applies per toolset. In a multi-server request through Claude's MCP connector (beta, Messages API), every remote Model Context Protocol server has its own `mcp_toolset` entry in `tools`, and options live inside that entry. Here only the second server's tools get deferred loading, through `default_config`, while the first toolset stays plain:

```json
{
  "tools": [
    { "type": "mcp_toolset", "mcp_server_name": "mcp-server-1" },
    {
      "type": "mcp_toolset",
      "mcp_server_name": "mcp-server-2",
      "default_config": { "defer_loading": true }
    }
  ]
}
```

Connection details are separate in the same way: each definition in `mcp_servers` carries its own `url`, `name` and `authorization_token`, so the servers can use different tokens.